**Reply to a reader: "Do I have to write the code that picks up sessions?"**

You asked whether self-hosting Claude Managed Agents (beta) with one sandbox per session means building a scheduler. That depends on which of three setups you pick. All three implement the sandbox-per-session pattern, in which each session gets a fresh sandbox that can have a separate filesystem, its own resource limits, and its own network controls.

| Setup | Claims work | Launches the sandbox |
|---|---|---|
| Helm chart on Kubernetes | Anthropic's dispatcher | The dispatcher, as a pod on your cluster |
| Spawn script | The `ant` CLI | Your script, on any platform |
| SDK poller | Your code | Your code |

Since you mentioned that you already operate a Kubernetes cluster, the first row lets you skip that code. Anthropic publishes the chart, `cma-sandboxes`, together with its images. Its dispatcher polls the work queue of your environment and assigns every session a dedicated pod. The environment key stays with the dispatcher, and no other component holds it.

You also asked who remembers where a long conversation's files are. The chart handles this through session affinity, which means that all messages of one session arrive at that session's sandbox. An idle session's pod eventually stops, yet its `/workspace` volume remains until the session ends. When another message comes, a pod starts on the same volume.

Without a cluster, look at the second row: you write only the launch step. The third row is for teams that want their own code in charge of both steps. If your agents rely on custom tools, keep in mind that the chart's pods don't support them.